Polling for records of a conversation shows what a user sent, but it comes too late to keep that message from the model. Retrieval after the fact, for audit and export, describes the Compliance API for Claude Enterprise organizations. A team that wants to enforce a model allowlist or a project-scoped restriction at the moment of the request needs an inline allow or deny decision instead, and it gets that from Inference hooks.